**Q: I was going to write a little function that takes our old thinking budget and returns a Claude Sonnet 5.6 effort level. What thresholds should it use?**

Skip the function, because there are no thresholds to put in it. No fixed mapping exists from a `budget_tokens` value to an effort level on Claude Sonnet 5.6, so the choice comes from testing.

Effort is the `output_config` setting that controls how much the model thinks under adaptive thinking, and its levels are `low`, `medium`, `high`, `xhigh` and `max`. Run your workload at `medium` first, then compare it with one or two other levels, for two or three in total, and keep the one that suits the job.